A consultant who publishes a private plugin catalog for a client's developers searches `marketplace.json` for somewhere to paste an access token, hoping nobody will have to configure anything locally.

No such field exists, and Claude Code holds no git token of its own. Whenever a user adds the marketplace, installs from it, or updates it, Claude Code runs `git` on that user's machine with interactive prompts turned off. It depends entirely on credentials the machine already has. The consultant's job is therefore to tell each developer what to set up beforehand: an SSH key that works without a passphrase prompt and a host already in `known_hosts`, or an HTTPS credential already stored by the git credential helper. On Team or Enterprise plans, distributing through Organization settings on claude.ai leaves users' git credentials out of it.